Some Claude Enterprise organizations want certain members to start with no default permissions, so that everything those members can access comes from the custom roles assigned to their groups in Claude. With group mappings turned on for Just-in-time (JIT) or SCIM provisioning, an admin gets this result by mapping the members' Identity Provider (IdP) group to the role called "Custom," which exists on seat-based and usage-based Enterprise plans.